**My Claude conversation has a compaction block already and it's grown long again. Can I compact a second time and still hold back the latest few turns?**

You can. With Claude API compaction (beta header `compact-2026-09-04`), the new block covers the old summary plus every message after it in the compaction request. Turns that you leave out of that request become the kept turns of the new block, the ones that follow it.

Say your history is block A followed by ten turns, and you send block A with the first eight to be compacted. Block B then covers A's summary and those eight turns, and the last two are kept after B. If a turn's thinking has to last through both compactions, both must have run on a model with preserved thinking, such as claude-opus-5-6.